`bash`, as an agent tool in self-hosted Claude Managed Agents, executes commands in a real shell that has the permissions and network access of the worker process, the program that runs the agent's shell and file tools. The worker adds no isolation of its own; whatever it runs inside supplies that. Under the Docker Compose stack or the `cma-sandboxes` Helm chart, every session's worker is started in a separate container or pod. A worker that you launch yourself belongs in a disposable container or VM containing nothing you need to protect.